**Watching a background run in a Managed Agents session**

To follow a workflow run, which the server executes in the background, read the session's event stream and look for `workflow_run.*` events. To steer when runs begin, describe the right moments in the agent's system prompt. Both steps assume that dynamic workflows, a Claude Managed Agents beta from October 9, 2026 that uses the `managed-agents-2026-04-01` beta header, are switched on. The switch is the agent's `multiagent` field, set to:

```json
{"type": "multiagent_20261001", "workflows": {"type": "enabled"}}
```